**Q: How does the scientific-problem-selection skill wrap everything up at the end?**

A: Two of its nine component skills handle that. Skill 8, Integration & Synthesis, synthesizes the work into a coherent plan. Its output is a Project Communication Package, and it is listed at 3-5 days. Skill 9, Meta-Framework, has a broader job: it orchestrates the complete workflow and results in a Complete Project Package, with a time estimate of 1-6 weeks. Both belong to the scientific-problem-selection skill in the Bio-Research plugin, which Anthropic publishes in its knowledge-work-plugins GitHub repository.